**`event.error&.message || "unknown"`: reading a `session.error` in Ruby**

This expression extracts printable text from a `:"session.error"` event on a Claude Managed Agents (beta) stream. Ruby's safe-navigation operator `&.` tolerates a nil `error`, and `|| "unknown"` supplies a fallback. The branch contains no `break`: the session's work can still be open after an error, so the loop reports it and reads on.

```ruby
case event.type
in :"session.error"
  puts "\n[Error: #{event.error&.message || "unknown"}]"
else
  # other event types
end
```